**What happens when our Claude Console credit balance hits zero?**

Access stops until you top up. A Claude Console organization that pays with prepaid usage credits, meaning a balance bought before use, can't call the Claude API or use the playground once those credits run out. Both become available again after you add more credits. Someone with an Admin or Billing role can buy them on the Console Billing page, and purchased credits are available immediately. If you'd rather not watch the balance by hand, the Console's auto-reload feature purchases additional credits automatically when the balance falls below a threshold you set.